Two conditions can leave a signed-in Claude Console user unable to start making a Developer API key for the Claude API: an organization admin may have turned off key creation, or the user's role may not permit it. In either case the symptom is on the API keys page, where the **Create key** button is missing or disabled. The prerequisite to verify ahead of time is the role, since it must allow key creation.